**Q: Is there a way to hook Claude up to Zoho's slide tool? I keep seeing it mentioned but I don't know where to get it.**

Yes. Zoho Show appears as a plugin in the Claude marketplace, at claude.com/marketplace/plugins/zoho-show. The listing sums up its purpose in one line: "Create, edit and manage presentation decks." To add it, open that marketplace page and use the "Add to Claude" button, which opens in a new tab. The stated scope includes making new decks as well as editing and managing them, so the Zoho Show plugin applies to presentations that already exist and to ones you have yet to build.